Only a shutdown should cancel a work item in the sample Python webhook handler for self-hosted Claude Managed Agents workers (beta). The loss or timeout of the delivery that started the item must leave it running. To get this, the handler puts the queued work in a task from `asyncio.create_task` and lets its `shutdown()` function be the one that cancels it. When the wait is canceled, the handler replies 503 with `{"status": "shutting down"}`. The wait itself is wrapped in `asyncio.shield`:

```python
try:
    await asyncio.shield(task)
except asyncio.CancelledError:
    return {"status": "shutting down"}, 503
```